status.anthropic.com is where to check for service-wide incidents when Compliance API calls fail. A narrower problem goes to a person: if any of the four local session 503 conditions (index unavailable, captured content unavailable, retention overrides not evaluated, tags unreadable) recurs across runs, contact your Anthropic representative and include the `request-id` response header. One exception applies. When a customer-managed encryption key is behind the captured content error, escalate only if the error continues while that key is usable. Local sessions are those run on users' machines.